**Q: Why is my Claude Code terminal session on Foundry starting in auto mode? I never picked a mode.**

Having no mode set is one of the conditions. Claude Code 2.1.332 (November 25, 2026) changed terminal and VS Code sessions that were moved to Sonnet 5 or Sonnet 5.5 so that they start in auto mode if no mode is set. The change covered three platforms: Bedrock Mantle, Google Cloud's Agent Platform and Microsoft Foundry. To stop it, set `disableAutoMode` to `"disable"`. Sessions where a mode is already set fall outside this change.